**Design note: a disposable environment per CI run in Claude Code**

*Goal.* Each smoke test of our runner image should run in a clean Claude Code self-hosted environment, a public beta feature on Team and Enterprise plans that runs cloud sessions on runners we operate.

*Approach.* The CI job creates an environment at the start and deletes it at the end. Both calls go to the endpoints that the **Cloud environments** admin page on claude.ai uses, and both must carry `anthropic-beta: ccr-byoc-2025-07-29`. The job starts its own runner, which registers into the new environment.

*Credentials and their jobs.* The environment secret returned at creation lets the runner register, and nothing more is expected of it: it isn't accepted for creating sessions. Session dispatch with `claude -p` relies on the claude.ai account signed in on the host. Creating and deleting the environment takes an access token from an account with an Owner role.

*Wiring on the CI host, in order.* First, export `E2E_REPLY_DIR` and install the capture hook, the Stop hook that writes Claude's final reply for each turn into that directory, where the test script reads it. Second, launch the runner with `SELF_HOSTED_RUNNER_ENVIRONMENT_SECRET=$ENVIRONMENT_SECRET` and `--lock-to-account <email>`. Third, export `CLAUDE_TEST_ENVIRONMENT_ID` set to `$ENVIRONMENT_ID`, the new environment's ID. Fourth, run the test script that dispatches a session and a follow-up and asserts on both replies.

*Why the lock.* The runner shares a host with Claude sign-ins. Setting `<email>` to the address that `claude -p` is signed in with keeps sessions belonging to other people away from them.